**Q: I've built gift pyramids in spreadsheets for years. What would Claude's version tell me that mine doesn't?**

Mainly the prospect math behind each tier, which a spreadsheet tends to hide. Filling in the tiers of a gift pyramid (the campaign goal split into gift levels) is the easy part. The harder number is how many qualified prospects stand behind those gifts. Closing three gifts at the $100K level means having nine to twelve qualified prospects at that level, and most mid-size organizations have four or five. The distance between those figures is the real feasibility question. The pyramid that Claude draws inline in the Claude app keeps the prospect requirement visible at every tier, so the shortfall shows up instead of staying buried.